Someone working in Claude, Claude Code or Cowork who wants to build and host a website or mobile app can use the same marketplace plugin in any of the three. That plugin is Floot. Its Claude marketplace listing names those three products as the places where it works, and says Claude builds using the person's existing subscription.